**Subagents with the Claude Messages API**

A subagent, when you build directly on the Claude Messages API, is simply one more request with a `messages` array of its own. Its view is limited to the context your code puts into that request, and the answer it produces goes back to the main agent. For example, a main agent deciding an insurance claim can send a subagent the claim record and one question, then use the reply in its decision.